**What drives sample size planning in a trial protocol**

Calculating a sample size that gives appropriate power for statistical testing is part of a trial's statistical planning, and that planning generally follows from the trial's main question. The name for that main question is the primary objective. This is how `FDA-Clinical-Protocol-Template.md`, the NIH/FDA template for Phase 2 and 3 trials in the anthropics/healthcare clinical-trial-protocol skill, describes it in the Primary row of its Objectives and Endpoints table.